# Preserved thinking on the Claude API: five terms defined

**Signature.** Each `thinking` block that the Claude API returns carries a `signature`. It records the model that produced the block, the conversation record and the previous thinking block, and the API consults it when the client replays the block.

**Prefix check.** The test of whether the conversation before a replayed block is unchanged. It runs on the request as the client sent it, so server-side compaction, context editing, thinking clearing and text that the API injects cannot fail it.

**Compared prefix.** The part of the request that the prefix check looks at. Today these parameters fall outside it: `model`, `max_tokens`, `temperature` and other sampling parameters, `tool_choice`, `metadata`, `stop_sequences`, `stream`, `service_tier`, `output_config` (effort included) and the `thinking` configuration. Request headers fall outside it too, with one exception. A beta that makes the API inject a tool server-side, as code execution and the web-search fallback do, alters the tool set although the body is identical.

**Model check.** A second, independent test that asks whether the model now reading a block reads blocks from the model that wrote it. A change of `model` triggers it, and it is reported as `model_binding_mismatch`. Because `model` is not in the compared prefix, a switch of model is never a prefix failure by itself.

**Unbroken run.** The shape that replayed thinking blocks must keep relative to their original sequence. A client may omit blocks from the start (oldest first), from the end, or altogether. The omitted reasoning is lost to the model, and the blocks that remain stay valid. Anthropic documents the three forms under "Leave out thinking".